**If my backend has a routing bug and sends customer X's request to customer Y's workspace, will Google Cloud IAM reject it? We're on Claude Models on Google Cloud (Anthropic managed), one project.**

Don't count on IAM to catch it. IAM roles on Claude Models on Google Cloud (Anthropic managed) are granted on the project and cover every workspace in it, so a caller permitted in the project is permitted in X's and Y's workspaces alike.

With one workspace per customer, separation depends on your application sending the right workspace ID, which on this platform goes in the request's base URL. For resources that certain people or services must not reach at all, use a separate Google Cloud project.